A grant coordinator at a research nonprofit often pauses before opening Claude. Some requests are quick questions about wording, while others mean handing over a folder of files and getting a finished draft back, and she is never sure at the start which one today's request will become.

Unified Claude removes that decision. It brings chat and Claude Cowork together on web, desktop, and mobile. Members of a Claude Enterprise organization used to pick one of the two before they began working with Claude; once they have unified Claude, they no longer make that choice. The coordinator can ask about phrasing and later have Claude work through her files, all in the same conversation. Chat (asking and getting a response) and agentic work (Claude running code or working with files and returning finished work) can both happen in that one thread.